# Plaintiff and Defense Framing Compared

Anthropic's litigation-legal plugin (repository anthropics/claude-for-legal) frames its work differently according to the side a lawyer represents. Its setup skill, `/cold-start-interview`, asks "Which side do you mostly represent?" immediately after asking how the user works litigation. The skill calls this question load-bearing for four things: risk-calibration framing, demand-letter posture, discovery stance and the way chronologies are built. The answer feeds /demand-draft, /demand-received, /subpoena-triage, /chronology and /claim-chart.

| Topic | Plaintiff / claimant | Defense / respondent |
|---|---|---|
| Risk calibration | Case value, contingency economics, client expectations, statute-of-limitations exposure | Exposure, reserves (in-house only), settlement authority, insurance coverage |
| Demand letters | Assertions the lawyer drafts and sends | Received and triaged |
| Discovery | Offensive | Defensive: responding, asserting privilege, narrowing |

Each framing carries further conditions. On the plaintiff side, settlement-authority conversations take place with the client rather than a general counsel (GC) or board, and for a plaintiff-side associate at a firm, partner review replaces escalation to a GC. On the defense side, exposure is assessed, reserved when the user is in-house, and tendered to insurance where applicable.

Two more answers exist for lawyers whose work is not one-sided: "Both," for a practice that regularly includes plaintiff and defense matters, and "Varies by matter," for a practice with no strong default. Under the skill's branching rule for these users, the interview captures the default, and five skills ask per matter when the side changes the output: `demand-draft`, `subpoena-triage`, `matter-intake`, `chronology` and `claim-chart`.